Casual, often peer-led learning opportunities make room for experimentation that people wouldn't otherwise carve out time for in their daily work, in the view of Anthropic field marketer Adam Ward. His own example is a single hour that he and his team spent on a weekly digest for sales reps. That hour took place at a marketing hackathon at Anthropic, set aside for rebuilding repeatable processes and workflows with Claude Code.